**Questions and answers on validation and gaps in the S&P Global funding-digest skill**

The funding-digest skill, in the partner-built S&P Global plugin, generates a one-slide digest of funding rounds. These answers cover how it treats names and missing data.

*What happens to a seed company after pre-validation?*
Seeds are the starting companies for a sector, and pre-validation runs them through `get_info_from_identifiers`. A seed that resolves with `status` "Operating" proceeds to competitor expansion. An unresolved name or a subsidiary is retried with an alias or legal name from `references/sector-seeds.md`.

*Do subsidiaries vanish from the digest?*
They are noted for context, but they are excluded from funding queries.

*Can validation be skipped for companies that the user names?*
No. Such companies are added to the universe directly, yet they pass through the same triage. The skill's reason is that even well-known brand names can fail silently.

*Does capitalization affect whether a name resolves?*
It does not: the skill states that "openai" equals "OpenAI". Spelling and punctuation do matter, and "Character.ai" can succeed where "Character AI" may fail. For doubtful cases the skill recommends the `company_id` (for example `C_1829047235`), which it says is guaranteed to resolve.

*What if a round has a close date but no announcement date, or the reverse?*
The slide's deal table must always carry both dates. The available date is shown, and the missing one is marked "—".